# Why a Claude Code session refuses a permission request from another session

A Claude Code session will not treat a permission request passed along by a different Claude session as if the user had made it. The receiver turns it down, and auto mode blocks it. This dates from June 6, 2026, when Claude Code 2.1.166 removed user authority from cross-session messages relayed through `SendMessage`.